**Wasn't Claude Haiku 3 switched off on February 19, 2026? My logs show it answering into March.**

Your logs are consistent with the schedule. February 19, 2026 was the day Anthropic announced the deprecation of Claude Haiku 3 (`claude-3-haiku-20240307`), and that announcement set the retirement for April 20, 2026. The Haiku model retired on the Claude API on February 19 was a different one, Claude Haiku 3.5, which may explain the mix-up. Claude Haiku 3 was then retired on April 20, 2026, and all requests to it began returning an error. The recommended migration target was Claude Haiku 4.5.